**Q: I received a Claude subscription as a present, but I don't own a credit card. Am I stuck until I get one?**

You're not stuck. No credit card is required for a recipient to redeem a Claude gift subscription. Go to claude.ai/gift/redeem on the web and redeem it there. Two other conditions can affect you, though. If you have an active mobile subscription on iOS or Android, you need to wait until it ends before redeeming. The gift also expires 365 days after the date it was purchased, so redeem it within that window.